An engineering lead named Devraj noticed that his senior developer had become a one-person queue. Since the team began having Claude write code, every change waited for her to read it line by line, because nothing else could say quickly whether it worked.

The cause is a late signal. Traditionally, CI reports minutes later, a tester days later, and production weeks later. When an agent produces the code, that delay means a person has to check all of its output, and that person becomes the bottleneck.

Claude Academy's AI-native SDLC playbook answers this with a feedback loop: the session gets a way to check its own work before a person sees it, by running the tests, running the build, or taking a screenshot. Claude iterates until the check passes, so what reaches Devraj's developer has already passed it.